A solo developer of a dog-training advice app wants weeks of old chat summarized and the latest exchanges left intact. Sample Python SDK code for Claude Opus 5.6 includes a `betas` argument, and she wonders whether it can be dropped:

```python
summary = client.beta.messages.create(
    model="claude-opus-5-6",
    max_tokens=16000,
    betas=["compact-2026-09-04"],
    messages=older,
    compaction={"type": "summarize"},
)
```

It has to stay. A Claude API beta header gives access to experimental features and new model capabilities before they join the standard API. Keep-tail compaction, which summarizes older turns and resends recent ones word for word after the summary block, is in beta on select models and requires `compact-2026-09-04`. Here `older` is the list of messages before her chosen cut. The header belongs on this compaction request and on the following request that sends the block with the kept turns.